**I put a GDPval score from Anthropic's cost-optimization results next to a published GDPval figure and they disagree. Is one of them an error?**

A mismatch doesn't have to mean an error. In Anthropic's run for the "Optimizing for cost and intelligence" guide, a Claude model did the grading, and Anthropic warns that absolute scores may differ from published results for that reason. GDPval scores knowledge-work deliverables against task rubrics, so the grader matters. The run took place on August 2, 2026, and covered 210 tasks of the released gold set with one attempt per task. Avoid treating its absolute scores as interchangeable with figures published elsewhere.